An infrastructure manager at a shipping firm wants web requests from employee-installed Claude Code add-ons to stop. These add-ons are mods, plugins that run code inside Claude Code, and they send such requests with `$.http.fetch`.

He has two routes. The first keeps user-installed mods from loading, through the built-in guard's option in managed settings:

```json
{
  "pluginConfigs": {
    "cc-plugin-sec-default@builtin": {
      "options": {
        "allowManagedModsOnly": true
      }
    }
  }
}
```

The second leaves mods on. He writes a policy mod, an organization mod that watches or refuses what other mods do, hooks `http.fetch` in it, and refuses requests from users' mods. That hook needs a `.catch` handler that refuses too. Claude Code skips a hook that fails, and the request then goes ahead, so a bug in his hook would otherwise let the traffic through.